**`retry_on_not_found`: a retry helper for Claude Admin API service account calls**

`retry_on_not_found` is a small Python helper from the Claude Cookbook for scripts that use `client.beta.organization`, the Admin API wrapper in the `anthropic` Python SDK (version 1.1.0 and later). It runs a callable up to six times, catches `anthropic.NotFoundError`, waits five seconds between tries, and re-raises the error on the final attempt. The helper exists because the service account endpoints can briefly answer 404 for an object created only seconds earlier.

```python
import time
import anthropic

def retry_on_not_found(call, attempts: int = 6, delay: float = 5.0):
    for attempt in range(attempts):
        try:
            return call()
        except anthropic.NotFoundError:
            if attempt == attempts - 1:
                raise
            time.sleep(delay)
```